**Q: What is VideoDB in the Claude marketplace, and who actually generates its answers?**

VideoDB is a plugin listed in the Claude marketplace for working with video. Its listing covers video editing, transcripts, summaries, clips, highlights, Shorts and Reels, subtitles and video search. On the second part of your question, the listing is specific: answers, summaries and translations come from VideoDB's hosted AI models. So when you ask the plugin a question about a video, request a summary of it or have something translated, that result is produced by models that VideoDB hosts. The listing page has an "Add to Claude" link for adding the plugin.